The proxy in front of a campsite-reservation site still reads keys from `x-api-key`, and the site's Ruby code calls Claude through `Anthropic::AWSClient`. In the Ruby SDK for API version `2026-10-21`, that client sends `api_key:` or `ANTHROPIC_AWS_API_KEY` as `Authorization: Bearer <key>`, so the proxy finds nothing.

A middleware, a function that edits each outgoing request, can move the key back:

```ruby
send_x_api_key = lambda do |req, nxt|
  next nxt.call(req) unless req.headers["authorization"] == "Bearer #{api_key}"
  nxt.call(req.with(headers: {**req.headers.except("authorization"), "x-api-key" => api_key}))
end
```

Its first line leaves alone any request that lacks the key, such as one redirected to another origin.

`Anthropic::Client.new` accepts this lambda as `middleware:`, but `Anthropic::AWSClient` has no such argument. The developer attaches it to every request instead:

```ruby
request_options: {middleware: send_x_api_key}
```